**I'm filling in a table of which Anthropic features apply to our requests to Claude Models on Google Cloud (Google managed). What goes in the Access Transparency row?**

Put "not covered." Requests to Claude Models on Google Cloud (Google managed) fall outside Access Transparency.

Keep that row separate from the one for Enterprise Frontier Safeguards (EFS), because the answers differ. EFS is offered in beta on Google Cloud's Agent Platform, where Cloud Storage buckets in your project hold encrypted copies of the prompts and responses it covers. Don't read the availability of EFS as a sign that Access Transparency comes with it: your Google-managed Claude requests remain outside Access Transparency's coverage.